**Can I set the API key or base URL from Rust code, or does the Claude client only take its setup from the environment?**

You can set them in code. The Anthropic Rust SDK (beta) has a builder for this: replace `Client::from_env()` with `ClientBuilder::from_env()`, chain the settings you want, and end with `.build()?`.

```rust
use anthropic::ClientBuilder;

let client = ClientBuilder::from_env()
    .api_key("my-anthropic-api-key")
    .build()?;
```

Pointing the client at a different address, such as a gateway, follows the same pattern:

```rust
let client = ClientBuilder::from_env()
    .base_url("https://gateway.example.com")
    .build()?;
```

`build()` can fail, which is why the `?` follows it. The client it returns is used as usual, for example with `client.messages().create(params).await?` to send a message to Claude.